**Restarting bucket verification that has stopped**

If a region has given up verifying your customer-owned bucket for Claude on Google Cloud's Agent Platform, verification begins anew once you send that region a bucket again. A different bucket isn't required, since resending the one already configured is allowed. Before resending, read `failed_checks` in the Claude API's beta data controls response to see what the last reported attempt did not pass. The storage status type for a region whose retries ended without a pass is `failed`.